**Reply modes carry no further fields**

How Claude takes part in a Slack channel is expressed through four reply modes in the schema of `anthropic_beta_claude_tag_slack_workspaces`, a data source of the public beta Anthropic Terraform provider. None of the four has any attributes listed in its nested schema, so there is nothing deeper to read. The setting itself is always null on a workspace, since no settings level passes it on and only channels store it. The four modes, found under `items.settings.reply_mode`, are `thread`, `mention_only`, `automatic` and `always_awake`.

```
items.settings.reply_mode   # always_awake, automatic, mention_only, thread
```